A DevOps engineer at a podcast hosting service is writing a nightly job that collects the company's Claude Code usage numbers. He has to decide which secret to give the job.

The Claude Code Analytics API (`/v1/organizations/usage_report/claude_code`) belongs to the Admin API, so it requires Admin API credentials. Three kinds work:

- a Console Admin API key
- an access token with the `org:admin` scope
- a personal or service account key scoped to the organization

A personal key carries the permissions of its user, and a service account key carries those of its service account, so he should check what the owning account is allowed to do. With a Console Admin API key, the call looks like this:

```bash
curl "https://api.anthropic.com/v1/organizations/usage_report/claude_code?starting_at=2025-09-08" \
  -H "anthropic-version: 2026-10-21" \
  -H "x-api-key: $ANTHROPIC_ADMIN_KEY"
```